After five edits to a crossword-hint generator's prompt, its author keeps dated copies of the file and compares them by eye. Sometimes she wants only the latest edit, and sometimes the total drift from the original.

The hillclimb eval report holds both views in a variant's `diffs` object within `state.json` (schema `hillclimb/v2`). The `incremental` array compares vN with vN-1 and comes from `change.patch`. The `cumulative` array compares vN with the baseline and is recomputed from snapshots. Entries in either array have the same two string fields:

```ts
diffs?: {
  incremental: [{ rel_path: string, unified_diff: string }],
  cumulative:  [{ rel_path: string, unified_diff: string }],
}
```

For `v5`, `incremental` shows the step from `v4`, while `cumulative` shows everything changed since the first variant.